# Code review: matching logic for a Security posture reconciliation job (Python)

A Python job compares stored Activity Feed attestation activities with a response from the Claude Compliance API's Security posture endpoint. The submitted draft:

```python
acts = [a for a in stored if a["organization_id"] == response["organization_id"]]
for entry in response["controls"]:
    newest = newest_for(acts, entry["id"])
    same_time = entry["attestation"]["attested_at"] == newest["created_at"]
    paired = entry["status"] == newest["status"]
```

**Wrong organization field.** An activity's `organization_id` has the `org_` prefix. The field that equals the response's `organization_id` is `organization_uuid`.

**String comparison of times.** `attestation.attested_at` corresponds to the `created_at` of the newest `attested`, `changed`, or `renewed` activity. Parse both and compare them as times, and handle a `null` attestation first.

**Statuses pair by mapping.** While the attestation is in effect, the mapping below applies. No response status pairs with `control_failed`.

**Nothing is set aside.** Unknown `action` values must leave the whole check, and each new one is flagged for review once. `controls[].id` equals the activity's `control`, except that `mdm_cowork_required_organization` counts as `mdm_chat_required_organization`. Three entry statuses are skipped, and a `not_evaluated` run does not count for that control.

```python
KNOWN_ACTIONS = {"attested", "changed", "renewed", "cleared", "lapsed"}
ALIASES = {"mdm_cowork_required_organization": "mdm_chat_required_organization"}
SKIPPED = {"descriptive", "not_applicable", "not_evaluated"}
PAIRS = {
    "attested_completed": "completed",
    "attested_accepted_risk": "accepted_risk",
    "failed_check_accepted_risk": "accepted_risk",
}

def comparable(stored, response):
    for a in stored:
        if a["organization_uuid"] != response["organization_id"]:
            continue
        if a["action"] not in KNOWN_ACTIONS:
            continue  # flag each new action value once
        yield ALIASES.get(a["control"], a["control"]), a
```

**Missing controls vanish.** Looping only over `response["controls"]` hides a control that has stored activities and no entry. Report such a control as not in the response, and never as `passed`.